**Disable emoji popup in Claude Code? It shows up after I type a colon and a couple of letters.**

Set `emojiCompletionEnabled` to `false` in `settings.json`:

```json
{
  "emojiCompletionEnabled": false
}
```

The popup belongs to Claude Code's emoji shortcode feature, which has two parts. One is the suggestion list that opens in the prompt input after `:` plus at least two characters of a name, such as `:hea`. The other is inline replacement, which turns a finished shortcode such as `:heart:` into ❤️ when you type the closing `:`. This setting disables both together, so the popup stays closed and complete shortcodes are no longer replaced with emoji.